**Q: Listing models doesn't run inference, so I figured the Models API on Claude Platform on AWS works without a workspace ID. Right?**

No. The `anthropic-workspace-id` header, which identifies the workspace a request targets, is required on resource requests as well as inference requests. The Models API is one of the calls that need it, along with the Messages API, the Files API and the Claude Managed Agents endpoints.

The exception on Claude Platform on AWS is the Admin API, whose requests can go out without `anthropic-workspace-id`. So the question to ask is whether a call belongs to the Admin API, and whether it generates tokens doesn't settle the matter. When you use the SDK's platform client, such as `AnthropicAWS` in Python (beta), it handles the header for you.